`NO_PROXY` lists the hosts that the agent (the Claude Code engine) in Claude Desktop on 3P reaches without the proxy. A bare hostname matches that host exactly. A leading dot covers a domain and its subdomains, so `.example.corp` matches both `example.corp` and `api.example.corp`. An entry in `host:port` form matches that host on that port only. This value for the `env` block of Claude Code managed settings uses a leading-dot suffix:

```json
"NO_PROXY": "localhost,127.0.0.1,::1,.example.corp"
```